**Compacting after every few tickets**

A ticket-processing agent benefits from a reset after a few cases: short records of tickets resolved, categories and outcomes stay, while full knowledge base articles, complete classifications and drafted replies go, and the next batch begins on a clean context. The Claude Cookbook's November 24, 2025 tutorial, which covers SDK-based compaction and recommends the server-side variant for Opus 4.6, gets this rhythm with a low trigger of 5,000 tokens. In `client.beta.messages.tool_runner` (Anthropic Python SDK 0.74.1 or later), that number goes in `context_token_threshold`:

```python
compaction_control={
    "enabled": True,
    "context_token_threshold": 5000,
}
```